Regional availability of Claude Managed Agents on Amazon Bedrock spans 14 AWS regions. Five are in Asia Pacific: `ap-northeast-1`, `ap-northeast-2`, `ap-south-1`, `ap-southeast-1`, and `ap-southeast-2`. Four are in Europe: `eu-central-1`, `eu-north-1`, `eu-west-1`, and `eu-west-2`. The remaining five are in the Americas: `ca-central-1`, `sa-east-1`, `us-east-1`, `us-east-2`, and `us-west-2`.